**How to test Claude Opus against Claude Sonnet on your own work**

Before testing, two questions give an early hint about which Claude model a job needs. How long would it take you without AI? How clear is the correct output? Longer projects and less clear outputs are where a more capable model tends to help most. The stakes, how easily you could verify the work yourself and how quickly you need a response count as well. A direct trial tells you more than these hints do.

**Choose two recent tasks.** One should be bounded and the other a long, multi-step job. The pairing is useful because a less capable model is faster and strongest on specific, bounded tasks, while a more capable one copes better with ambiguity and with long work where an early mistake carries through every later step.

**Run each task on Opus and on Sonnet.**

1. Decide what a good result looks like before running anything.
2. Open a new chat for each model, supply the same prompt and files, and leave effort (the setting for how hard the model works) at its default.
3. Continue until you have a result you would use, noting how many follow-up turns or retries it took.
4. Compare the results one task at a time.

**Read the outcome.** Roughly equal turn counts mean that either model suits this kind of work, so keep your usual one. If one model needed fewer turns, or found something that matters, use it for similar work.

Turns matter because cost per task outweighs cost per token, a token being a small unit of text that Claude processes. A more capable model costs more per token in general, yet it can be cheaper on long or hard tasks by finishing in fewer turns.